**Is `sso_login_succeeded` an account-level event in the Compliance API Activity Feed? Which ones are?**

It isn't; no `sso_login_*` type is account-level. Account-level means the activity belongs to a member's account and has a `null` `organization_id`. Eleven types qualify:

- Email-link and social sign-ins: `magic_link_login_succeeded`, `social_login_succeeded`
- Signing out: `user_logged_out`
- Deleting an account: `account_deleted`
- Trusted devices: `trusted_device_enrolled`, `trusted_device_credential_rotated`, `trusted_device_revoked`
- Step-up verification: `step_up_authentication_succeeded`, `step_up_authentication_failed`, `step_up_credential_enrolled`
- Personal settings: `claude_user_settings_updated`

The last one has an exception. When a `claude_user_settings_updated` activity does carry an `organization_id`, it belongs to that organization, and the account-level rules don't apply to it.